Duplicate accounts are a risk whenever a product spreads signing in with Claude (beta) over more than one OAuth app. To avoid them, choose one production app and keep sign-in on it throughout the life of your integration. The cause is how users are identified: the same person is reported to each app under a different user identifier, the `sub`.